A maintainer of an open-source web framework has heard that Anthropic publishes an AI-powered security reviewer for pull requests, and before trusting it she wants to know whether there is a built-in way to check how well it performs. There is. Anthropic's GitHub repository anthropics/claude-code-security-review includes a directory, `claudecode/evals`, that holds the SAST Evaluation Tool. SAST stands for Static Application Security Testing, and the SAST tool being evaluated is the repository's own Claude Code Security Reviewer. The evaluation tool works on individual GitHub pull requests, so she can pick one PR from her project and examine what the reviewer reports on it. The repository's main README recommends the Claude Security plugin's GitHub Action instead of this action, which she should weigh before adopting it.